A paralegal is handed a set of litigation documents and told to put the events in date order. Nobody has mentioned how the firm came to hold them.

The chronology skill in the litigation-legal plugin of Anthropic's anthropics/claude-for-legal repository raises that point before any work on the set begins. It tells Claude to ask: "Were any of these documents obtained through disclosure or discovery in legal proceedings?" Documents obtained that way may carry limits on their use.

If the answer is yes, the skill seeks this confirmation: "This use is within the proceedings in which the documents were disclosed, or I have permission / consent, or the documents are now public." Where the paralegal cannot confirm it, the skill raises a flag: "⚠️ Disclosed documents may have use restrictions. Confirm this use is permitted before proceeding."